**A reply mode edit that left no trace in the channel's time**

On a Slack channel shared across several workspaces of an Enterprise Grid, a person switches the reply mode, and the channel's last-changed time may stay put. Claude Tag Bundles are a second gap: adding one to a channel or taking it off doesn't by itself advance that time. For Bundles, look at where the Bundle is attached. The field with these two gaps is `updated_at` in the beta Claude Tag API, available only on Claude Enterprise.